After an evening with Anthropic's quickstart "Build your first MCP server for Claude", Priya has a small JavaScript program on her laptop that rolls dice when Claude Code asks it to. Her company sells scheduling software for dental clinics, and her manager asks whether the exercise leads anywhere or gets thrown away.

The program is a working MCP server, meaning a program that gives Claude tools it can call, and it has three ways forward. Priya can grow it into her own product's tools, adding functions about appointments where the `roll_dice` example stands now. She can wrap it in a plugin. She can also host it for people on claude.ai, who see an MCP server as a connector. The quickstart version runs only on her machine, so authentication and hosting are pieces that she adds afterward.